A 409 comes back when a federation issuer is given a name that another issuer in the same Anthropic organization already holds. In the Anthropic Terraform provider, that slug (lowercase letters, digits and hyphens only) is the `name` argument of the `anthropic_federation_issuer` resource. Only one other argument is mandatory. It carries the exact string that appears in the `iss` claim of the identity provider's JWTs, and it is called `issuer_url`.

```terraform
resource "anthropic_federation_issuer" "example_federation_issuer" {
  issuer_url = "https://token.actions.githubusercontent.com"
  name       = "github-actions"
}
```